`AnthropicBedrockMantle` and `Anthropic` are the two kinds of SDK client that can reach Claude on Amazon Bedrock's `bedrock-mantle` endpoint. The first is the dedicated Bedrock Mantle client, under its Python and TypeScript name, and the SDK requires it for signing requests with SigV4, the AWS request signature scheme. The second is the standard client pointed at a custom base URL, and it authenticates with a bearer token only. In Python, the dedicated client is created this way:

```python
from anthropic import AnthropicBedrockMantle

client = AnthropicBedrockMantle(aws_region="us-east-1")
```